**Reading the history of a single chat**

To read what was said in one chat, along with metadata about its files, a Claude Compliance API client puts the chat's tagged ID into the URL path. For a chat identified as `claude_chat_abc123`, the request looks like this:

```
GET /v1/compliance/apps/chats/claude_chat_abc123/messages
```

The ID fills the `claude_chat_id` path parameter, and the operation is named Get chat messages.